Token counts times the listed rate: that was the whole formula in a museum audio-guide app's cost estimator. The app reuses a cached catalogue of exhibits in every prompt and pays extra for speedier narration scripts from Claude Opus 5.5. The estimates never quite match actual spend.

The formula is missing a layer. Fast mode (`speed: "fast"` on a Messages API request) lists Claude Opus 5.5 at $8 USD per million input tokens and $40 USD per million output tokens, but those figures aren't always the final rate. Prompt caching multipliers are applied on top of fast mode prices, and so is the data residency multiplier. An estimator should start from the fast mode price and then apply whichever multipliers a request is subject to. Anthropic's Pricing page has the complete details, while on Claude Models on Google Cloud (Google managed), Google Cloud sets fast mode prices.